The night before a fundraising appeal goes out, a university alumni officer worries that it will break in Outlook, that a link is dead, or that the footer is not ready. He wants a check that cannot accidentally mail anyone.

`qa-email-html`, a skill in the Email Design & Copy - Automations.app plugin for Claude, reviews email HTML without sending anything. Its review covers responsive layout, Outlook fallbacks, accessibility, broken or unsafe links, asset handling, copy consistency, the preheader (the preview text beside the subject) and marketing footer readiness. Each of his three worries is on that list: Outlook fallbacks, broken links and footer readiness. He would hand the appeal's HTML to the skill for review, and no email would be sent in the process.